Hannah is designing an order summary for a bakery wholesaler that shows up right in a Claude chat. Stakeholders keep adding to it: twelve fields, five buttons across the top, a three-dot menu and a link into each line item. She needs firm limits to bring to the review meeting.

Her summary is an inline card, the compact component that an MCP App (an interactive interface inside Claude's conversation) embeds directly in the chat. Anthropic's design guidelines set these constraints for inline cards:

- Height auto-fits to the content, with no nested scrolling.
- There are at most 2 actions, placed at the bottom of the card.
- The card shows at most 4-5 data points.
- Drill-ins, breadcrumbs and multiple views are out.
- Controls stay visible, with no menus or popovers.

Hannah cuts the design to five fields and two bottom buttons.